When a law clinic student finds a point marked as uncertain in a generated output, two responses are right: research it, or ask the professor. Removing the marker and carrying on is the wrong response. In the legal-clinic plugin of Anthropic's claude-for-legal repository, the marker takes the form `[UNCERTAIN: ...]`, and the guidance on handling it is among the verification habits taught by the `/ramp` onboarding skill.